**RocketReach plugin, person lookup: accepted inputs and output?**

The component for this is enrich-person, part of the RocketReach plugin for Claude Code and Cowork. It looks up a person's profile by any of these inputs: name, email, phone, LinkedIn URL, NPI number, or a name together with an employer. It returns the person's profile along with verified contact info, specifically emails and phones. For lookups of companies instead of individuals, the plugin has a separate component, enrich-company, which accepts a name, domain, LinkedIn URL or ticker symbol.